**A request rejected by the gateway or provider**

Sometimes a prompt sent from Claude for Excel, PowerPoint, Word, or Outlook reaches the organization's LLM gateway or cloud provider (Bedrock, Vertex AI, or Foundry) and is turned away. For the fullest account of why, the IT team can look in the gateway or provider logs. In the Claude for M365 add-in itself, this kind of rejection shows up as a 400 error or as the text "Something went wrong with your request".